A nonprofit's operations director holds a Consumer Key from her Salesforce admin and wants fundraisers' Claude Desktop apps to reach donor records. She manages settings in the browser, so she adds Salesforce's hosted MCP server in the Enterprise Admin Console.

At claude.ai → **Organization settings**, she opens the **Connectors** page under **Desktop 3P**, clicks **Add → Blank** under **Managed MCP servers**, and fills in the entry:

| Field | Value |
| - | - |
| **Name** | `salesforce` |
| **Transport** | **Streamable HTTP** |
| **URL** | `https://api.salesforce.com/platform/mcp/v1/platform/headless` |
| **OAuth** | **Bring your own client** |
| **Client ID** | The Consumer Key |
| **Authorization server** | `["https://login.salesforce.com"]` |
| **Callback host** | `localhost` |

The Consumer Key belongs to the agent registered for Claude Desktop in Salesforce's Headless Toolkit App. She types the name exactly as shown, because Claude Desktop matches the entry by name to the server that the Salesforce plugin defines. Clicking **Save changes** finishes the step.